On a Friday afternoon, an operations lead named Callum is asked to change one access group's label to "Engineering". It is a one-time fix in his company's Claude Enterprise organization, and he has a terminal open and no wish to write a program.

A single curl call to the Claude API's Update RBAC Group endpoint does it. He sets `RBAC_GROUP_ID` to the group's ID and `ANTHROPIC_API_KEY` to his key, then runs:

```bash
curl https://api.anthropic.com/v1/organizations/rbac_groups/$RBAC_GROUP_ID \
    -H 'Content-Type: application/json' \
    -H 'anthropic-version: 2026-10-21' \
    -H "Authorization: Bearer $ANTHROPIC_API_KEY" \
    -d '{
          "name": "Engineering"
        }'
```

The endpoint uses POST, and the JSON body carries the new name. A 200 response returns the group, with `name` showing "Engineering". The call is available to Claude Enterprise organizations only, and it cannot change a group provisioned by an identity provider (source type `"scim"`).